**We re-run a big evaluation suite against the Claude API every week and nobody watches it run. Is there a way to pay less without getting worse answers?**

Submit it through batch processing. A batch takes 50% off every token in each request, and for unattended work it ranks just behind prompt caching among the free cost levers, meaning the ones that cut the bill without lowering output quality. Evaluation runs are a typical fit, along with backfills and scheduled jobs. Set up caching first, then add batching. Results come back asynchronously within a 24-hour window, each batch request is single-shot with no tool loop in the middle, and Managed Agents sessions can't use batch processing.